Traffic entering an MCP Tunnels (private beta) deployment on Docker Compose passes from cloudflared, Cloudflare's tunnel agent, to the MCP Gateway on port 8080. The cloudflared side of that handoff lives in `config/cloudflared-config.yaml`:

```yaml
ingress:
  - service: http://mcp-gateway:8080
```

The gateway listens on `listen_addr: ":8080"`, reads `tls.cert_file: /data/tls.crt` and `tls.key_file: /data/tls.key`, and connects only to ranges in `upstream.allowed_ips`. With `tunnel_domain` set to a value like `abcd1234.tunnel.anthropic.com`, a `routes` entry such as `docs: http://docs-mcp.internal:8080` treats `docs` as a subdomain prefix. These fields, plus `log_level` and `shutdown_timeout: 30s`, belong in `config/mcp-gateway.yaml`.